An on-call engineer pulls incident logs into Claude Code through a monitoring tool's MCP server, and the bigger pulls exceed what Claude Code allows into the conversation. The default maximum for MCP tool output is 25,000 tokens. The `MAX_MCP_OUTPUT_TOKENS` environment variable changes it, set in the shell before Claude Code starts:

```bash
export MAX_MCP_OUTPUT_TOKENS=50000
claude
```

After raising the limit she still sees a warning in the transcript viewer. That is a separate mechanism: it displays whenever any MCP tool output exceeds 10,000 tokens, and that threshold is fixed. The variable applies to tools that don't declare their own limit. It also leaves a character threshold untouched: for such tools, a successful foreground result without images is saved to a file once it passes 50,000 characters.